**Four chores around every client meeting**

A junior financial advisor spends his evenings on paperwork. He reviews files before meetings, types up notes afterward, enters changes into the firm's software, and writes recap emails. A senior colleague handles more clients and seems to leave on time.

Zocks, an AI assistant for financial advisors available through the Claude Marketplace, takes on each of those chores. It preps the advisor, takes detailed notes, updates the firm's systems, and drafts the follow-up. The system updates are possible because Zocks reads from and writes back to the tools a firm already runs.

Zocks presents this as a way to "make every advisor as productive as your best." It also claims that the admin work disappears across the whole firm, "not just for early adopters." Both statements are the company's claims about its own product.